Claude Cowork is the Claude product in which a user hands Claude a task. Claude then works across the user's files, calendar, email, messaging app, the web and whatever other tools the user connects, and it keeps working until the job is done. Anthropic contrasts this with asking an AI for answers: in Cowork the user is handing over the work itself.